A URL copied from a browser's address bar needs editing before it goes into a domain filter for Claude's web search tool. The scheme at the front comes off, leaving a bare domain, and a path may stay. So `https://example.com` is written as `example.com`, and `https://example.com/blog` is written as `example.com/blog`. This format applies on the Claude API to entries in `allowed_domains` and to entries in `blocked_domains`.